"Which tables do I need?" is the question in front of a developer at a translation agency. He is laying out a small warehouse to hold exported history from the agency's Claude Enterprise organization, so team leads can look back at how Claude was used on finished jobs. So far he has a single table, for conversations.

The Compliance API fits this job, and it covers more than conversations. It retrieves six kinds of data for audit and export:

- activity
- chats
- files
- projects
- session transcripts
- users

His schema can give each kind its own place. The agency's export job calls Anthropic's API to fetch the data after the fact, so the warehouse describes what has already occurred. Allowing or denying a request while it is happening is handled by a separate Claude Enterprise feature, Inference hooks.